**Q: My DCF's implied price is far too low. After years of doing these, my instinct is that an overly high WACC could be behind it. Does Anthropic's dcf-model troubleshooting guide agree?**

It does, as one of four things to examine. For an implied price that is far too low, the troubleshooting guide of the dcf-model skill in anthropics/financial-services says to check whether WACC (the weighted average cost of capital) is too high. The first item on its list, however, is to verify that net debt versus net cash is correct. The other two items are to review whether the projections are too conservative and to consider whether terminal growth is too low.